Pre-warming, the practice of writing the Claude API prompt cache with a `max_tokens: 0` request, gives the entry no extra lifespan. The entry follows the normal TTL (time to live), like one written by an ordinary request. On the default cache, keeping it alive through a stretch without real requests takes a new warm-up at least every 5 minutes. Real requests arriving more often than that keep the cache warm by themselves, and an interval re-warm should not be added for them.